A food-truck ordering app closes for winter, and its developer plans to shelve the agent's notes in November and switch them back on in April. The shelving step needs a second look.

In Claude Managed Agents, those notes live in a memory store (beta), a collection of memories that carries across sessions. The store can be archived in Python like this:

```python
client.beta.memory_stores.archive(store.id)
```

Archiving is one-way, and no unarchive operation exists. From that point the store is read-only and can't be attached to new sessions, so April's sessions could not use it. It also drops out of `client.beta.memory_stores.list()` results unless `include_archived` is set to `true`.

For a seasonal pause, the store should stay unarchived. Archiving suits a store that is finished for good, such as notes about a truck that has been sold.